Mismatched package versions, deprecated import patterns, duplicate imports and SSR (server-side rendering) hydration errors are common pitfalls when CKEditor 5, a rich-text editor, is added to a JavaScript project. One tool whose listing claims protection against such problems, together with CKEditor's official best practices built in, is the CKEditor plugin for Claude in the claude.com plugin marketplace.